**Stdin input and flag precedence in `ant`**

Standard input (stdin) can carry the full request body for a command of `ant`, the CLI for the Claude API. The body is written as a JSON or YAML document. Every field in it is sent, including nested fields for which no flag exists. Flags may be used on the same command: the CLI merges the document's fields with them, and the flags take precedence.